**When Claude Code heads the wrong way or changes too much**

If Claude Code has edited more than you wanted, a follow-up message can trim the work: `that is too much. keep only the changes to the validation logic in src/forms/ and undo your other edits`. If the approach itself is wrong, name the requirement it violates and ask for another: `that is not right: the function signature needs to stay backward-compatible. try a different approach`. The Claude Code prompt library lists these as "Narrow the scope of a change" and "Course-correct a wrong approach."